# How Audience Strategies processes research interviews with Claude

Audience Strategies, a five-person team working across the UK and Australia, uses Claude Enterprise to research and write the annual "State of Electronic Music" report. Its interview workflow, as described in Anthropic's case study, runs as follows.

1. **Share one knowledge base.** The team works in Claude Projects, which are shareable projects with attached knowledge files. All research materials are live-linked from Google Docs. The case study says this removes version control issues and keeps every team member on the same dataset.
2. **Upload the transcripts.** Interview transcripts come from otter.ai and go into dedicated Claude projects.
3. **Ask for a summary.** The analysis happens through a series of prompts, one of which has Claude produce a high-level summary of the key takeaways.
4. **Sort the insights.** Claude categorizes them by report section: economic impact, cultural significance, and policy challenges.
5. **Pull quotes.** Claude extracts quotations that capture unique perspectives.
6. **Look across interviews.** Claude identifies themes that emerge over multiple transcripts.
7. **Apply the "CEO method."** The letters stand for Check, Edit, and Own, and the team does all three for every piece of AI-generated content.

Responsibility for accuracy stays with the team. Founder David Boyle put it this way: "We stand by everything in the report. If there's a mistake, that's on us, not on AI."

According to the case study, preparing for and analyzing an interview fell from 2 hours to 25 minutes with Claude, and the report covered 30% more topics than earlier reports.